Kofi's gateway throttles MCP traffic by a tenant value in an HTTP header, while his server acts on the JSON body. He wonders what happens if a caller puts one tenant in the header and another in the body.

SEP-2243, an MCP proposal for the Streamable HTTP transport (created 2026-02-04, now Final), calls this header spoofing. Servers MUST validate that header values match the corresponding request-body values. Without that check, a malicious client could bypass rate limits by spoofing tenant identifiers, route a request to a less-secured region while executing operations meant for a high-security region, or evade security policies by misrepresenting the operation.

Kofi adds the comparison to his server. For example, `Mcp-Name: foo` with `"params": {"name": "bar"}` must be rejected with 400 and error code `-32001`. The current MCP specification is authoritative for anything changed after finalization.